**The "Custom" connector level and per-tool permissions**

"Custom" is the connector level in a Claude Enterprise custom role that reveals the connector's tools as individual rows on the Connectors tab. Each tool can be set to "Always allow," "Needs approval," or "Blocked," so the role can reach part of a connector without reaching all of it. With Jira set to Custom, its `search_issues` tool at "Needs approval," and every other Jira tool at "Blocked," members with the role can search Jira and do nothing else there. Another role held by the same member may grant more, since the most permissive grant applies.